**I raised `MCP_TIMEOUT` in Claude Code so my slow MCP tool would have longer to run. That's the right variable, isn't it?**

No, that one covers a different stage. `MCP_TIMEOUT` limits how long an MCP server may take to start up, and it defaults to 30000 milliseconds (30 seconds). The limit on executing an MCP tool is `MCP_TOOL_TIMEOUT`, whose default is 100000000 milliseconds, roughly 28 hours. Both take values in milliseconds.

If a tool on an HTTP, SSE, or claude.ai connector server is being cut off, keep in mind that each request to those servers also has a 60-second default limit, which rises only when `MCP_TOOL_TIMEOUT` or the server's own `timeout` is above 60000.

```bash
export MCP_TIMEOUT="60000"
export MCP_TOOL_TIMEOUT="300000"
claude
```